**Showing the user a transcript line that Claude doesn't see**

Suppose a Claude Code mod needs to show something like a build status inside the terminal transcript, right after the newest message, and keep it fixed at that position while later messages arrive. Claude Code calls that kind of line a row, and it is invisible to Claude. A mod, which is a plugin with its own hook code, creates one with `$.ui.place`, available from Claude Code v2.1.314 onward.